**Two files, two slots: following one case through an eval run**

In the Claude API workflow `/claude-api hillclimb`, a Claude-powered app is run repeatedly against a fixed eval, changed, and run again. The runner is the program that executes the cases. It records each case in two places: a line in `results.jsonl` and a trace file holding the conversation turn by turn. Both places accept an `attachments` list, and the direction of the artifact decides which one to use.

Take `case_3`, where the app reads a PDF and produces a web page. The PDF goes into the model, so it belongs on the results row:

```json
{ "prompt_id": "case_3", "rep": 0, "prompt": "...full prompt text...",
  "attachments": [{"kind":"pdf","ref":"baseline/inputs/case_3.pdf","alt":"source doc"}] }
```

Here `kind` states the artifact type, `ref` gives the path and `alt` carries a description. The report's full viewer places this artifact above the first user turn.

The web page comes out of the model. The runner first writes it to disk under the variant directory, which is `v2/` for this round, and then attaches it to the turn that produced it:

```json
{"role":"assistant","content":"...","attachments":[{"kind":"html","ref":"v2/out/case_3.html"}]}
```

The full viewer shows the page below that assistant turn.

Both `ref` values are written relative to the flow root, the directory that contains `baseline/` and `v2/`. The rule holds whichever report is built. The full viewer renders the referenced file, while the lite report renders no artifacts, so its readers open the file at that path themselves.